A financial analyst named Daniel has Claude prepare work on a schedule, and his company uses an Enterprise plan with a limit on how long data is kept. He asks two things: when the clock starts for each job, and what goes away when time runs out.

According to Anthropic's December 8, 2026 changelog entry, the retention period for a covered Claude Cowork scheduled task run is counted from that run's last activity. Once the period ends, the run is permanently deleted, and its transcript and workspace files are deleted along with it. Custom data retention covers most scheduled runs on Enterprise plans, using the chat retention period, or the period for all data if that is shorter. Daniel should therefore expect a covered run's files to be gone for good after that point. The Help Center has details on what is deleted.